**Starting early doesn't make calls parallel**

Browser and computer calls that begin during streaming still execute singly and in the order Claude wrote them. After a failure, that toolset's remaining calls in the turn don't run. Your checks also keep their place ahead of each call: the SDK consults the URL policy, the file policy and the `confirm` approval callback first, though `confirm` may fire before the response has finished. All of this describes early start in the tool runner for the beta Python and TypeScript toolsets, turned on with `stream` plus `run_tools_eagerly` (TypeScript: `runToolsEagerly`).